# What can and cannot be changed in Claude subscription billing

For Claude Pro, Max, and Ultra subscriptions purchased on the web, billing items fall into three groups: those a subscriber edits directly, one that needs a workaround, and one that is fixed.

**Directly editable: the card and the invoice name.** Both are set in Settings > Billing. A subscriber changes the card by clicking "Update" next to the payment method, entering the new card details, and clicking "Update" to save. That card becomes the default payment method, every future renewal is charged to it, and the previous card stops being billed. While adding or updating a payment method, the subscriber can also check the "Use a different name on invoices" box to have invoices show a name other than the one tied to the payment method.

**Changeable by workaround: the billing date.** The date on which a Pro, Max, or Ultra subscription is charged cannot be changed directly. A subscriber who prefers another date unsubscribes from the current plan and then resubscribes on the preferred day, and the new monthly billing cycle is established on that date.

**Fixed: a paid invoice.** After payment, an invoice is finalized and its information cannot be edited. The limit applies to Anthropic's internal teams too, who can neither reissue a paid invoice nor modify information on previous invoices. A subscriber who wants a particular name on an invoice therefore needs to check the different-name box before that invoice is paid.